Once an environment secret has expired, no runner can use it to register with a Claude Code self-hosted environment (public beta, Team and Enterprise plans). Runners are the processes that execute cloud sessions on your hosts. To stay ahead of the deadline, generate a replacement on the **Configuration** tab of the environment. Runners on v2.1.346 or later publish the expiry to Prometheus as a Unix timestamp, except those started with a work order, which omit it. The series is named `claude_code_self_hosted_runner_environment_secret_expiration_timestamp_seconds`.